**Checklist for the operator and the Owner once a repeated MCP tunnel setup succeeds**

Use this checklist when setup of a Claude Enterprise MCP tunnel failed, was run again through an HTTP forward proxy, and passed. The operator runs the installs. The Owner works on the tunnel's page. A setup token is a credential whose holder can add or revoke a certificate authority (CA) on the tunnel. If none was created for the tunnel, skip steps 1 to 5; otherwise do them once per token.

1. **Owner:** Revoke the token under **Setup tokens** right away, if it isn't revoked yet.
2. **Operator:** Print the CA fingerprint of each install of the tunnel. Leave none out because it is stopped or because it shares a cluster or host with another. Use the install's own name and cluster context on Helm, or its own deployment directory on Docker Compose. An added host uses its first host's CA.
3. **Owner:** Match those fingerprints against **Certificates**. This step exists because a CA added with the token stays on the tunnel after the token is revoked. Don't look for the forward proxy's CA here, since it isn't expected.
4. **Both:** If a listed CA has no one to account for it, follow the procedure to revoke an unused certificate. It first excludes the case of an old CA that an install is still serving.
5. **Both:** If that check leaves the CA unexplained, follow the response for a compromised MCP tunnel as well, whether or not the Owner has revoked the CA.
6. **Operator:** Complete the install or procedure that failed, followed by the rest of the repair.
7. **Operator:** Run the tunnel client's `doctor` command to confirm that the client uses the forward proxy.